Shorter times for running experiments and testing new financial tools matter to a trading firm whose edge depends on research speed. Anthropic's case study on Jane Street reports that the firm got this reduction, and that its AI agents became able to handle longer, multi-step tasks. The model credited with both changes is Claude Fable.